A product counsel is following a proposed rule that isn't final, and his team hasn't decided whether to comment on it. He expects to see it among the deadlines due this month, and it isn't there.

The gap-surfacer skill in the regulatory-legal plugin of Anthropic's claude-for-legal repository places it elsewhere on purpose. Entries of type `watch` (a forward-looking item with no compliance obligation today) and `comment-decision` (a pending choice about filing a comment) go in their own status report section, "👀 Watch items (forward-looking — pre-rule)". Its table looks like this:

```markdown
| ID | Item | Type (ANPR/NPRM/RFI) | Comment deadline | Owner |
|---|---|---|---|---|
```

These pre-rule items, such as ANPRs, NPRMs and RFIs, are not compliance gaps. Listing them separately keeps the overdue and due-soon bands limited to real compliance deadlines. He should look for his item, and its comment deadline, under Watch items.